**Create a Memory and List Memories**

Create a Memory and List Memories are two operations of the beta Memories API for Claude Managed Agents memory stores. They share one path and differ only in the HTTP method. `POST` creates a memory in the store given by `{memory_store_id}`, and `GET` lists the memories in that store.

```
POST /v1/memory_stores/{memory_store_id}/memories
GET  /v1/memory_stores/{memory_store_id}/memories
```